After a long exchange about a library's plan to change its lending policy, the head librarian wonders how much more explaining is needed before any drafting starts. Anthropic's doc-coauthoring skill, in the anthropics/skills repository, defines an exit condition for Context Gathering, its first stage.

Enough context has been gathered when Claude's questions show understanding, meaning it can ask about edge cases and trade-offs without needing the basics explained. At that point the skill doesn't have Claude move on automatically. It asks the librarian whether there is more context to provide or whether it is time to start drafting the document. If the librarian wants to add more, the skill says to let them. When they are ready, the workflow proceeds to Stage 2, Refinement & Structure.